**Q: Just finished setting up litigation-legal and I'm new to all this. I heard the recommended first command is the portfolio one because you don't have to type anything in. Did I hear correctly?**

You did. The cold-start-interview skill of the litigation-legal plugin (anthropics/claude-for-legal) has Claude suggest `/portfolio-status` as the first command, for two reasons: it shows at a glance where the portfolio sits, and it needs zero input to try. The command rolls up risk distribution, upcoming deadlines and stale matters across the active portfolio. If you would rather start elsewhere, the same suggestion invites you to say what's on your plate and let Claude pick.